**Q: I've skimmed the Peec AI plugin's page in the Claude marketplace, and my impression is that its tools split into ones that list things and ones that fetch reports, with more of the first kind. Have I got that straight?**

Yes. The Peec AI plugin for Claude, which its listing presents as a way to analyze a brand's visibility across LLMs (large language models), has eight tools that fall into two groups by name. Five are listing tools that start with `list_`: `list_projects`, `list_brands`, `list_prompts`, `list_topics` and `list_tags`. The other three are report tools that start with `get_` and end in `_report`: `get_brand_report`, `get_domain_report` and `get_url_report`. That makes five listing tools against three report tools, with the reports named for a brand, a domain and a URL.